# Compatibility mode in Claude Code's MCP client

The Model Context Protocol (MCP) is the open standard that Claude Code uses to reach external tools and data. From v2.1.323 onward, Claude Code talks to MCP servers only through its v2 client runtime, which supports protocol revision 2026-07-28. Starting one of these versions with the environment variable `MCP_SDK_GENERATION=v1` does not bring back an older runtime. It runs the v2 runtime in *compatibility mode*, which uses the earlier handshake and weaker sign-in checks.

Two of the changes concern the protocol. Every server connects with the handshake that predates revision 2026-07-28, and the `MCP_PROTOCOL_NEGOTIATION` variable, which normally controls whether Claude Code asks servers about that revision, has no effect on this whatever its value. Tool calls also don't become MCP tasks.

The other two changes concern MCP OAuth sign-in:

* Sign-in goes ahead when the authorization response names an unexpected issuer, or names no issuer although the server's metadata promises one.
* Token requests may go to an `http://` token endpoint that is not at `localhost`, `*.localhost`, `127.0.0.1`, or `::1`.

These relaxations carry real risk. A sign-in can complete during an authorization server mix-up attack, and credentials can travel over the network unencrypted. Remove the variable as soon as your servers work without it.

A debug log shows which mode is active. Start a session that has an MCP server:

```bash
claude --debug-file /tmp/claude-debug.log
```

Then search `/tmp/claude-debug.log` for `mcp runtime arm`. If that line ends with `(source: env_v1_compat)`, the session is running in compatibility mode.